# How to drive the Zoom Video SDK from a WPF window

The SDK wrappers guide in the Zoom plugin (`partner-built/zoom-plugin` in `anthropics/knowledge-work-plugins`) reaches the native C++ Zoom SDK from C# through `ZoomSDKManager`, a managed class written in C++/CLI. These steps follow its WPF example.

**Step 1: copy the SDK DLLs.** Add a post-build event so the Zoom SDK's DLLs land in the output directory:

```batch
xcopy /Y "$(SolutionDir)sdk\x64\bin\*.dll" "$(OutDir)"
```

**Step 2: get the wrapper and subscribe.** Import the namespace with `using ZoomVideoSDK.Wrapper;`. `ZoomSDKManager` is a singleton, so the `MainWindow` constructor reads its `Instance` property and attaches a handler to the status event:

```csharp
_sdk = ZoomSDKManager.Instance;
_sdk.SessionStatusChanged += OnSessionStatusChanged;
```

**Step 3: initialize, then join.** The join button handler passes the SDK's binary folder to `Initialize`, which returns a boolean. The join call runs only when that value is true. The token argument comes from a text box where the JWT token is entered.

```csharp
bool initialized = _sdk.Initialize(@".\sdk\x64\bin");
if (initialized)
{
    _sdk.JoinSession(
        sessionName: SessionNameTextBox.Text,
        token: JwtTokenTextBox.Text,
        userName: UserNameTextBox.Text
    );
}
```

**Step 4: show status on the UI thread.** The handler for `SessionStatusChanged` must change controls on the UI thread, which WPF reaches through its dispatcher:

```csharp
private void OnSessionStatusChanged(string status, string message)
{
    Dispatcher.Invoke(() => {
        StatusLabel.Content = $"{status}: {message}";
    });
}
```

A WinForms app does the same job with `this.Invoke((MethodInvoker)delegate { ... })` in place of `Dispatcher.Invoke`.